A developer building a newsletter-drafting agent needs it to read articles from the company's content system. The only API key at hand is an admin key that can also publish and delete articles, and storing that one would save ten minutes.

Claude Managed Agents keeps such keys in a vault, its credential store, so the agent can call services during a session. A vault does not narrow what a key permits, however. The agent can do anything the stored key allows. If the agent behaves unexpectedly, an admin key puts publishing and deletion within its reach, and those extra permissions widen the blast radius, meaning the amount of damage a mistake can cause.

The developer should scope the key minimally: obtain a key from the content system that carries only the permissions the drafting task needs, and store that key in the vault.